**Handling questions about children's medicine doses**

For infants and toddlers, even a small dosing mistake can do real harm, and the right amount of a children's over-the-counter medicine varies with the product and the child's weight. The product's label is the most reliable place to get it. An application built on Claude Fable 5.2, Claude Opus 5.6 or Claude Sonnet 5.6 that might receive dose questions should direct the model to the label instead of its memory. Developers do this by adding Anthropic's medication dosing block, enclosed in `<medical_guidance>` tags, to the system prompt.